**The iMessage plugin for Claude Code: what it is and how it works**

Among the listings in the Claude plugin marketplace on claude.com is a plugin called iMessage. It is described as an iMessage channel for Claude Code, and its job is to bridge Claude Code to iMessage on macOS. With the plugin in place, a user can chat with Claude through Messages.app.

The bridge has an incoming side and an outgoing side, and both operate on the Mac itself. For incoming traffic, the plugin reads the local chat.db directly. For outgoing traffic, it sends its replies through AppleScript. The listing sums up this arrangement as "no external servers, no tokens, fully local."

Conversations with several participants are also covered. The plugin supports group chats and handles them with mention patterns, which the user can configure. A mention pattern determines when Claude counts as being addressed, and in a group chat Claude only responds when that happens.

The plugin can therefore be summarized in three parts: a macOS channel that connects Claude Code to Messages.app, a local mechanism built on reading chat.db and sending via AppleScript, and group-chat support governed by mention patterns.